Leo is setting up a saved request in his API client so the on-call team can refresh an agent's GitHub credential quickly. The URL and body are in place, but the headers tab is blank and he doesn't want to guess at values.

The request is the Claude API's Update Session Resource call (`POST /v1/sessions/{session_id}/resources/{resource_id}`), a beta Managed Agents endpoint that currently rotates tokens only for `github_repository` resources. Its example requests for the Claude API, Claude Platform on AWS and Google Cloud (Anthropic managed) all send the same three headers:

```
Content-Type: application/json
anthropic-version: 2026-10-21
anthropic-beta: managed-agents-2026-04-01
```

`Content-Type` marks the body as JSON, and the beta value names the Managed Agents beta. Authentication is added separately and differs by platform; against `api.anthropic.com` the example uses `Authorization: Bearer $ANTHROPIC_API_KEY`.